**Session resource endpoints (Claude API beta)**

Session resource endpoints in the Claude API beta live under a session's `/resources` path. On the collection, `POST` adds a resource and `GET` lists the session's resources. An individual resource, identified by `{resource_id}`, accepts `GET` for retrieval, `POST` for an update and `DELETE` for removal.

```
POST   /v1/sessions/{session_id}/resources
GET    /v1/sessions/{session_id}/resources
GET    /v1/sessions/{session_id}/resources/{resource_id}
POST   /v1/sessions/{session_id}/resources/{resource_id}
DELETE /v1/sessions/{session_id}/resources/{resource_id}
```